**`--load-args-file` errors and limits in the MCP Inspector**

`--load-args-file` supplies per-call arguments to an MCP Inspector load test as NDJSON, and two problems with the file fail the run: it can't be read, or one of its lines isn't a JSON object. Either exits `1` with `load_args_invalid`. The option also can't be combined with `--load-scenario`, the flag for a weighted mix of steps, because those steps carry their own `args`.